**Extended context in Claude Desktop behind a Claude apps gateway**

Some Claude models can run with a 1M context window, among them Claude Opus 4.6 and later, Claude Sonnet 4.6 and later, and the Fable models. When a Claude apps gateway running Claude Code v2.1.284 or later serves Claude Desktop, the model picker adds a 1M context option to each listed model that can run that way. The option is the model's `[1m]` variant.

The gateway decides by looking at the entries in the `models` section of `gateway.yaml`, where `upstream_model` maps an `id` to a model on each upstream, the place inference goes. Two situations withhold the option. In the first, some upstream that can serve the entry maps it to a model without 1M support, and an upstream reached only on failover counts. In the second, no Claude model is named in the `id` or in any `upstream_model` value, as with a custom alias routed to an application inference profile ARN.

Administrators have two ways to change what the picker offers:

- **Show only 1M.** Set `modelPrefer1mContext` to `true` in the policy's `desktop` block, which holds Claude Desktop settings. Members need Claude Desktop 2.31226.0 or later.
- **Add the option manually.** Use this when the gateway server is older than v2.1.284 or the entry names no Claude model. List the model twice, under its plain ID and with `[1m]` appended, such as `corp-sonnet` and `corp-sonnet[1m]`, and give both the same `upstream_model` map. Claude Desktop presents the pair as one model with a 1M option.

The gateway doesn't check a `[1m]` entry before serving it, so list one only for a model that your upstreams serve at 1M.